**I was given Analytics access but can't find it in organization settings**

*My admin says my custom role on Claude Enterprise includes Analytics. I've looked through organization settings and there's nothing there. Did the permission fail?*

You're looking in the wrong place. Claude Enterprise members who receive Analytics access through a custom role view analytics in Settings > Analytics, not in organization settings. Open Settings and go to Analytics there. If your admin changed your role very recently and you still don't see it, keep in mind that role changes may take up to 15 minutes to take effect across the platform, and you may need to refresh your browser.